Mean time to triage fell from 25 minutes to under 3 at one Fortune 500 insurer. Across production deployments more broadly, investigations finished up to 44 times faster, roughly 67% of analyst time was reclaimed, and data costs were up to 82% lower than legacy SIEM (security information and event management) ingestion. These figures are reported in the Claude case study on Vega and describe customers of Vega's agentic cyber defense platform, which uses Claude for reasoning.